**One install method for two Claude Code setup failures**

Two common Claude Code setup failures can be handled the same way. In the first, the machine's Node is older than version 18, and Claude Code reports an unsupported version or crashes silently. In the second, npm stops with an `EACCES` permission error. An install method that ships with its own runtime and replaces the npm route covers both cases. That method is the native installer, run as `curl -fsSL https://claude.ai/install.sh | bash`.